**Listing a vault's credentials in Terraform**

To read the credentials held in a particular vault from a Terraform configuration, supply that vault's identifier as the String argument `vault_id`. No other argument is mandatory. The data source that does this work is `anthropic_beta_vault_credentials`, part of the public beta Anthropic Terraform provider published as `anthropics/anthropic`, which manages an Anthropic organization and its Claude Managed Agents resources as code.

```hcl
variable "vault_id" {
  type = string
}

data "anthropic_beta_vault_credentials" "creds" {
  vault_id = var.vault_id
}
```